"Can our agents use the Claude models we already buy through our cloud account?" That question came from the founder of a museum audio-guide startup, whose script-writing agents were about to move onto the company's own machines.

Self-hosted Claude Managed Agents allows this. A self-hosted server sends model calls to the Claude API by default, and it can send them to one of four other places instead:

* Amazon Bedrock
* Claude Models on Google Cloud (Google managed)
* Microsoft Foundry
* A model gateway that the startup runs itself

The destination is called the inference provider, and it is chosen with `inference.provider` in the server's settings file. Access comes first: the founder requests self-hosted Claude Managed Agents by contacting the company's Anthropic account team. Some tools and agent settings depend on the provider, so feature support is worth checking before picking one.